Elif has Claude converting a sprawling test suite to a new framework. Partway through, the work shows "Claude ran out of context on this turn", and she isn't sure whether to wait or step in.

In Claude Code Projects (public beta), each task runs as a thread, a full session that Claude starts and that reports back to the project conversation. This message means the thread filled its context window.

The rest of the message tells Elif what to do. If it says the thread continues in a fresh session, she can leave it alone, because it carries on by itself. If it doesn't say that, she goes to the project conversation and asks Claude to start a new thread for the test files that remain.